**`CLAUDE_PROJECT_DIR` and plugin variables in Claude Code hooks**

`CLAUDE_PROJECT_DIR` is an environment variable that a Claude Code command hook's script can read whether the hook uses exec form (`args` set, no shell) or shell form (`args` omitted, command passed to a shell). Hook scripts that belong to a plugin can also read two more variables, `CLAUDE_PLUGIN_ROOT` and `CLAUDE_PLUGIN_DATA`. The two forms support the same set of path placeholders, such as `${CLAUDE_PLUGIN_ROOT}`.